Generating a Canva design with empty image slots yields a layout full of default landscape placeholders. To avoid that, Claude holds all generation calls whenever a template has more image slots than the content brief has photos, for example five slots and one photo, and asks the owner whether to repeat that photo, supply more, or switch to a simpler template. Such shortfalls show up in a table that has one row for each slot of each design and lists date, slot name, slot kind, available asset and status. This slot-by-slot gap table is part of canva-creator, a skill in Anthropic's small-business plugin.